**Configuring an agent's web tools without writing SDK code**

Someone setting up a Claude Managed Agents agent (beta header `managed-agents-2026-04-01`) in the Claude Console visits two places to configure the web tools fully. Localizing searches with `user_location` and limiting fetched content with `max_content_tokens` both require opening the agent configuration's Raw view. Permitting or blocking sites is done on the agent form itself, from the row for `web_search` or the row for `web_fetch`, in the card labeled Built-in tools.